**I keep flipping between my editor and a browser tab to remember what each Claude request option means. Is there a faster way in TypeScript?**

Hover over the name in your editor. The Anthropic TypeScript SDK (`@anthropic-ai/sdk`) documents each method, request parameter and response field in docstrings, and most modern editors show those docstrings on hover. That covers a method like `client.messages.create()`, a parameter like `max_tokens`, and a response field like `usage`.

The library also includes TypeScript definitions for all request parameters and response fields. You can use them in your own code, for instance `Anthropic.MessageCreateParams` for a request object and `Anthropic.Message` for the response.